There are two ways to tell a Claude Managed Agents (beta) agent that a task deserves a dynamic workflow run: a standing line in its `system` prompt describing when to start one, and a direct request from the user inside a `user.message`. The standing line should always be present once the feature is on, because the configuration alone only makes runs possible. That configuration is `"workflows": {"type": "enabled"}` in a `multiagent` block of type `multiagent_20261001`.